Over months of use, the saved notes of Priyanka's research agent have become a tangle. Every Friday she opens them next to the week's conversation history and rewrites the notes by hand into a better order. She works at a small market-research shop and would like her Fridays back.

The Claude API has a feature for this work: a dream, represented by the `BetaDream` object in the Dreams API. A dream is an asynchronous job that reads a memory store and past sessions, then writes a reorganized version of that memory store. Because it is asynchronous, it carries a status such as `pending`, `running`, `completed`, `failed`, or `canceled`.

By default the result goes into a new memory store and Priyanka's original stays untouched. The Dreams API is in research preview, and its request and response shapes may change without the deprecation period of stable endpoints.